**Self-test: everyday features of Claude Code 2.1.339 and 2.1.340**

Claude Code 2.1.339 was released on December 7, 2026, and 2.1.340 on December 8, 2026.

**1. How do you search a chat in the new look of the VS Code extension?**
Press Ctrl+F, or Cmd+F on macOS. Version 2.1.339 added Find there. It also added suggested follow-up tasks that start in a new session with one click, forms for answering MCP servers that ask for input, and session renaming by Claude when you ask or when the topic has clearly changed.

**2. Can you keep working on your Mac during computer use?**
On macOS 15 or later, yes, because 2.1.340 moved computer use into the background. The `/config` option "How Claude uses the apps you allow" switches back.

**3. Will Claude Code on the web confirm before you archive an idle cloud session with running background tasks?**
Usually not, following a change in the 2.1.340 release. Archiving can stop those tasks.

**4. Can a new Remote Control session at claude.ai/code start in a subfolder?**
Yes. The 2.1.339 release added a folder picker for subfolders of the folder that `claude remote-control` runs in. Claude Code v2.1.334 or later is required.

**5. What happens when a conversation is about to continue on a different account or organization?**
Version 2.1.339 added a terminal prompt that offers to exit, change login or continue in a copy. The "This session belongs to another account" dialog gained a "don't ask again" choice, and `CLAUDE_CODE_DISABLE_ACCOUNT_DIALOG=1` turns the dialog off.